**Writing a Claude apps gateway upstream for a proxy that needs developer identity**

Suppose your own proxy lives at `upstream-gateway.internal.example.com` and should know which developer each request came from. Four pieces go into one entry under `upstreams:` in `gateway.yaml`: the provider type, the proxy URL, a key for the proxy supplied through `${VAR}` expansion, and the identity flag, `forward_user_identity`.

```yaml
upstreams:
  - provider: anthropic
    base_url: https://upstream-gateway.internal.example.com
    auth:
      api_key: ${PROXY_KEY}
    forward_user_identity: true
```

This configuration works on a gateway running Claude Code v2.1.233 or later. Use it only for a proxy under your control, since developer emails are sent to that URL.